**How Claude Cowork follows leads**

Claude Cowork, once given a starting point, works across connected tools without needing direction at each step. It pulls search terms from what it finds, follows people to their updates, follows those updates to the data they reference, and reconciles sources that disagree. The work can continue for as many steps as the task requires. When Claude begins building a deck, it is drawing on evidence that it gathered and cross-referenced itself.